A real-estate startup labels every outbound API call in its architecture map. One service, a home-search chat built on Claude, lets the API summarize earlier messages when conversations get long, and the developer needs to know which call the feature's data terms attach to.

The service uses threshold compaction, a beta feature on select models that replaces older context with a summary at a token threshold. Its data handling terms name one applicable endpoint: `/v1/messages` with `context_management`. For that combination, the feature is eligible for zero data retention (ZDR), with restrictions applying to Covered Models, and it is not HIPAA eligible.

On the map, the developer finds the `/v1/messages` calls that carry a `compact_20260112` edit in `context_management.edits`, together with the `compact-2026-01-12` beta header, and attaches those two statuses to them.